For an internal activity feed, Cheng Ryan wants each change to a shared set of agent notes labeled as coming from an agent, a script, a person or a background workload.

In the Claude API's beta List Memory Versions response, `created_by` carries this. Its `type` is one of four values, each paired with its own ID field:

- `session_actor` has `session_id` (`sesn_...`) and is an agent acting during a session.
- `api_actor` has `api_key_id` (`apikey_...`) and is a direct caller of the public API. The ID identifies the key, not the secret.
- `user_actor` has `user_id` (`user_...`) and is a human, for example in the Anthropic Console.
- `service_account_actor` has `service_account_id` (`svac_...`) and is a workload, for example one authenticated via Workload Identity Federation.

Cheng adds an "unknown" label too, since `created_by` is `null` when the author wasn't recorded.